**Q: I assume I still need to verify the regulatory citations in an aia-generation assessment myself, even with pinpoints and tags on them. Is that so, and where should I start?**

Yes, you do. The default template of the aia-generation skill (ai-governance-legal plugin, anthropics/claude-for-legal) ends with a "Cite check" notice saying that the citations were generated by an AI model and have not been verified against primary sources. Before the AI impact assessment is certified or relied on, each cited provision should be checked in a legal research tool such as Westlaw, EUR-Lex or your firm's platform, confirming the pinpoint, its currency, and any delegated or implementing acts.

Tags such as `[EUR-Lex]` or `[web search — verify]` show where each citation came from. Start with the `verify` tags, which carry higher fabrication risk.